Before each run, a documentation-site generator for open-source libraries clones the target repository itself, just to check that the address is right. The developer worries that a mistyped repository would otherwise be noticed only after the agent had spent tokens.

Claude Managed Agents catches this case at the start. A session is one run of a hosted agent, and a mount is a repository or file attached to that run. When the code calls `sessions.create()`, the platform resolves the session's resources, so a bad `github_repository` mount comes back as an error from that call, before any tokens are used. The generator can handle the error there and show it to the library's maintainer.

A successful call proves less than it might seem. Creating the session does not itself provision the sandbox, the container where the agent's tools execute, so success does not mean that a container is running.